During 2026, Anthropic-operated platforms lost an Opus model three times. January 5 ended `claude-3-opus-20240229` (Claude Opus 3), deprecated since June 30, 2025. June 15 ended `claude-opus-4-20250514` (Claude Opus 4), whose notice came on April 14, 2026. August 5 ended `claude-opus-4-1-20250805` (Claude Opus 4.1), which had been deprecated on June 5, 2026. A developer cleaning any of these IDs out of Claude API code has only one recommended target to remember, `claude-opus-4-8`.